**Messages sent mid-turn in Claude Code 2.1.359**

Mid-turn messages were handled in two new ways from Claude Code 2.1.359 (January 5, 2027). A message sent before Claude starts thinking or replying began restarting the turn, so both messages get one answer. A message sent during a long shell command began moving that command to the background, so Claude reads the message sooner. The second change applied on Bedrock, Vertex and Foundry and with telemetry off.